**How much setup the common tasks need**

Fatima administers developer tools at an insurance software firm. She has blocked out several days to configure Claude Code, the coding agent that reads repositories, edits files, and runs commands, before letting anyone try it.

Most of that time isn't needed. The Claude Help Center describes ten common developer use cases for Claude Code, including fixing a failing test, understanding unfamiliar code, and writing tests. Only one requires configuration: issue-tracker integration, where Claude Code reads a ticket and implements the fix. It needs a one-time setup of an MCP connector (MCP is the open standard that connects the tracker), done in `.mcp.json`. A few other use cases have small prerequisites, such as running `gh auth login` once to authenticate the GitHub CLI before reviewing pull requests. Developers can try tasks like test fixes while Fatima sets up the connector.